Stronger client recommendations, backed by additional scenarios, were the benefit that investment bankers gained according to an Anthropic customer case study. The bankers ran those extra scenarios with Crunched, an AI Excel analyst for finance and consulting power users, while it was running on Claude Opus 4.5. The case study placed this within a pattern that extended across project and deal types.